Two Amazon S3 buckets belong to a bird-identification app, one set up long ago and one recently, and nobody remembers which can take conversation records and case files. On Claude Platform, with customer-owned storage for Enterprise Frontier Safeguards (EFS, in beta), the names of the roles that give Anthropic access to each bucket settle it:

- Names beginning with `anthropic-efs-<RoleDigest>-` mean the bucket can receive Transcripts and Safety Cases.
- Fixed names, for example `anthropic-efs-ingest`, mean it can't.

Suppose the app's production workspace points at the bucket with fixed role names. To get Transcripts and Safety Cases, the team changes to a new bucket and picks it under both storage settings for the workspace, **Sealed Safety Data storage** and **Safety Case and Transcript storage**.